In a study-buddy chatbot, Claude suggested a likely address for a library's changelog, and the student replied, "Yes, open that." The page was never retrieved, and the developer suspected a bug.

This is intended behavior of Claude Platform's web fetch tool. To minimize data exfiltration risk, Claude cannot fetch URLs that appear only in its own output. A URL can be fetched only if it has already appeared in the conversation in one of these places: a user message, a client-side tool result (output from a tool that the application runs), or an earlier web search or web fetch result.

The chatbot has two fixes. The student can paste the link into a message, which makes it an allowed URL. Alternatively, the developer can also enable the web search tool, so that Claude locates a named page first and then fetches the address from the search results.